**Questions before scheduling the `v1beta1` move for self-hosted Claude Managed Agents**

Operators who run self-hosted Claude Managed Agents on Google Kubernetes Engine (GKE) need to migrate from `v1alpha1` to `v1beta1` of the Agent Sandbox add-on's API, which underlies the pods where agents run shell and file tools.

*Will sessions be affected?*
They can be. The period in which sandboxes may stop working starts with the cluster upgrade and lasts until the move is complete. Do a rehearsal on a staging cluster, and run the real move during low session activity.

*Which Helm versions work?*
Helm 3 works, as does Helm 4.1.1 or later.

*What else has to be in place?*
The server must be on the latest release already. The person running the move needs that release's archive, its images pushed to the registry, and cluster administrator rights.

*We deploy with Argo CD. Can sync stay on?*
No. Disable it, or any similar automation, until the source it syncs from reflects the changes you made.

*Our cluster is on 1.36.3-gke.1767000 or later and we're upgrading releases too. Do we follow the upgrade guide as written?*
Only partly. Upgrade the server chart, but replace the guide's `helm upgrade` of the sandbox chart with your GKE version's migration path. Before 1.37.2-gke.1325000, that means holding automatic upgrades and moving immediately. From 1.37.2-gke.1325000 on, it means recovering the cluster.

*What belongs in the change plan?*
Six tasks, in this order:

1. Bring GKE to a version that serves both APIs.
2. Update every sandbox values file.
3. Switch the environments.
4. Get all objects stored as `v1beta1`.
5. Mark `v1beta1` as the sole stored version.
6. Update the owner references.

Add a final task for checking the migration.